When several sources name a model in Claude Code, a priority order decides which one applies. The lowest rank belongs to the default for new sessions, `ANTHROPIC_DEFAULT_MODEL=<alias|name>`. Above it sits the permanent `model` field in a settings file, then the environment variable `ANTHROPIC_MODEL=<alias|name>`, then the startup flag, as in `claude --model opus`. A choice made during the session ranks highest, and the command for it is `/model <alias|name>`, or `/model` alone to open the picker.